**Q: How do I tell from Terraform whether an agent has been archived, and what format are the dates in?**

Check `archived_at` on the `anthropic_beta_agent` data source, which the Anthropic Terraform provider uses to read a Claude Managed Agents agent. That String records when the agent was archived, and it is null for an agent that has not been archived, so a null comparison answers your first question. The other two date fields, `created_at` and `updated_at`, are Strings holding timestamps in RFC 3339 format. All three attributes are read-only.

```hcl
output "is_archived" {
  value = data.anthropic_beta_agent.example.archived_at != null
}
```